**Our load balancer closes idle connections at exactly 30 seconds. Fine for streaming structured outputs from Claude?**

That's too tight, so raise it. During a long pause in a structured outputs stream, the Claude API sends `ping` events, and those can be 30 seconds apart. An idle timeout of 30 seconds or less can cut off a stream that is still in progress. Set it higher than 30 seconds.

There's a second check for the client. Before your code uses the output, read the stop reason in the `message_delta` event. A refusal or the token limit can end a response early, and the stop reason is how you find out before parsing.